# Checklist: replaying a stored conversation from a different account

Conversations sometimes start under one Claude API account and continue under another, for example when transcripts are imported into a new deployment. The `thinking` blocks in those transcripts may not travel with them. Go through these points before relying on the earlier reasoning.

1. **Identify the model that produced each block.** Blocks from Claude Haiku 5.5, Claude Sonnet 5.5, Claude Fable 5.2 and Claude Mythos 5.2 work only in the account that produced them or in one linked to it. Claude Opus 5.6 and Claude Sonnet 5.6 follow the same account rule, though this has not yet been observed directly.

2. **Expect success, with less context.** A Claude Haiku 5.5 block sent by an unrelated account is dropped before the model sees it, and the request goes through.

3. **Look for the report.** With the beta header, the Claude API and Google Cloud Vertex AI list that drop as follows; without the header it is silent.

   ```
   {"type": "thinking_dropped", "reason": "organization_binding_mismatch", "path": ...}
   ```

   Claude Fable 5.2 and Claude Mythos 5.2 blocks get the same reason on the Claude API and, where offered, Google Cloud Vertex AI.

4. **Allow for the producing account's standing.** The API can also omit a block from another account that is no longer in good standing. This covers requests to Claude Fable and Claude Mythos models, Claude Opus 5, Claude Opus 5.6, Claude Opus 5.5, Claude Sonnet 5.6, Claude Sonnet 5.5 and Claude Haiku 5.5. The model answers without that reasoning, and cleaning up history edits does not change the outcome.

5. **Import without rewriting.** Claude Opus 5.6 and Claude Sonnet 5.6 also run the prefix check, which tests that the history before a block is unchanged, on every account.